**Finding which connectors were requested and what was decided**

Two sources answer this for a Claude Enterprise organization. Decisions made with Enterprise Admin API keys, whether approvals, denials, or blocks, are recorded in the Compliance API Activity Feed. The connectors and connector requests themselves became readable on December 9, 2026 through the Admin API's Connectors API, then in beta, using a Compliance Access Key. For that key to read them, it needs the scope `read:compliance_org_data`.